After adding a `CacheControl` marker to a Claude API request in C#, a developer can check whether prompt caching is actually producing hits. The evidence is in the usage data that comes back with the response. Read `response.Usage.CacheReadInputTokens` for tokens read from the cache and `response.Usage.CacheCreationInputTokens` for tokens counted toward creating it.

```csharp
Console.WriteLine($"read: {response.Usage.CacheReadInputTokens}");
Console.WriteLine($"created: {response.Usage.CacheCreationInputTokens}");
```